**Q: Our Windows client built on the Zoom Video SDK runs fine but crashes when we close it. What order should teardown happen in?**

A crash on exit points to an incorrect cleanup order, according to the troubleshooting guide in the partner-built Zoom plugin (`anthropics/knowledge-work-plugins`). It gives four steps. Leave the session first with `sdk->leaveSession(false)` if `sdk->isInSession()` is true. Then wait for the `onSessionLeave` callback, and keep processing messages while you wait. After that, call `sdk->cleanup()`, and destroy the SDK object last with `DestroyZoomVideoSDKObj()`.

```cpp
void Cleanup() {
    // 1. Leave session first
    if (sdk->isInSession()) {
        sdk->leaveSession(false);
    }
    
    // 2. Wait for onSessionLeave callback
    // (process messages while waiting)
    
    // 3. Cleanup SDK
    sdk->cleanup();
    
    // 4. Destroy SDK object
    DestroyZoomVideoSDKObj();
}
```